The portfolio-monitoring skill belongs to the valuation-reviewer agent plugin in Anthropic's GitHub repository anthropics/financial-services. Its job is to track and analyze how a portfolio company performs against plan. The skill ingests monthly or quarterly financial packages, extracts key performance indicators (KPIs) from them, flags variances to budget and produces summary dashboards.